**Scope of compliance-arrangement settings**

Compliance-arrangement settings in the Claude Compliance API's `SettingRetrieveResponse` are those that report an arrangement with Anthropic, such as zero data retention or customer-managed encryption keys (CMEK). Each one reports whether its arrangement is in place at the organization level. A retention setting on an individual workspace is not reflected in the response from `GET /v1/compliance/organizations/{organization_id}/settings`.